Before leaving for site visits, construction project manager Aisha starts a cost summary with Claude on her office computer, then emails notes to herself so she can continue on her phone.

Her company's Claude Enterprise organization can end that habit with the unified Claude experience, which merges Chat and Cowork. A member can start a task in the desktop app and pick it up on web or mobile.

Access to her own machine is optional. Through the Claude desktop app, Aisha can link her computer so Claude can work with local folders, local MCP servers, and applications. That link is governed by the organization's device policies. For web, mobile, and scheduled tasks it is also governed by the Computer access setting, so whether her phone session can use the office computer depends on how her admin has set it.